Moving to a rebuilt server left a marina booking service with two problems at once. The certificate is out of date, and Docker won't start the renewal container, reporting `bind source path does not exist`. The developer keeps retrying the renewal.

On a Docker Compose install of a Claude Enterprise MCP tunnel, Docker can report that message when all of `data/` was lost. The developer should look in the install's deployment directory to see whether that happened during the move.

If the whole directory is gone, the order matters: create the data directory again first, and only then deal with the expired or unrenewed server certificate. The renewal steps that follow are for a certificate issued by the setup component, and they run on the first host. With a research preview tunnel, this applies only on release 3.0.0 or later.